voiceflow-debug is the diagnostic skill in the Voiceflow plugin for Claude. It diagnoses broken Voiceflow behavior from three kinds of evidence: configuration, traces and transcripts. The plugin's listing on claude.com names four situations that the skill is meant for, in these words: "Use for wrong routing, failed tools, empty values, or unexpected answers." It is one of the six skills listed for the plugin.